**How do I give Claude a new session in the main part of a Slack channel?**

Use this command at the channel's top level, outside any thread:

```
!restart
```

In Claude Tag, a channel where Claude works at the top level carries one session for the channel itself. That session reads top-level messages and handles top-level @-mentions, which is how context carries from one top-level ask to the next. Sending `!restart` at the top level replaces that channel session. The session being replaced is the channel's own, which is separate from the sessions bound to individual threads.